Bundle credentials in Claude Tag carry a warning about who can use them. Wherever the Bundle is attached, in a Slack channel or a workspace, anyone able to work with Claude there can have Claude use the credential. Give each secret only the access Claude needs before you add it with the Claude Tag API, the beta interface for Claude Enterprise organizations.